**Why release 3.0.0 lists no separate setup image**

The component list for release 3.0.0 of the Claude Enterprise MCP tunnel stack (December 15, 2026) had a Helm chart, a proxy image and a tunnel client image, with no entry of its own for the setup component. Setup ran from one of the two images already listed. That image was the proxy image, `tunnel-gateway`, and not `tunnel-client`.